When Anthropic publishes a fresh version of its zero data retention eligibility list, or retires the version you matched against, no resubmission is required for end customers who were marked earlier. The new file is meant for end customers still unmarked. What stays unchanged on Claude Platform is each existing eligibility mark, held under `efs_edc_20261119` in a user profile's `policy_attestations` (beta `platform-efs-attestation-2026-11-05`).